**I thought the auto mode change wasn't due until February 16, 2027. Why is Claude Code already asking me to approve commands through our company gateway? I even have `CLAUDE_CODE_AUTO_MODE_SERVER=0` set.**

That date doesn't protect sessions behind an LLM gateway. There, approval prompts or denials can already take the place of Claude Code's own classifier requests, which are the fallback safety checks auto mode makes when the server's checks don't reach the session. The value of `CLAUDE_CODE_AUTO_MODE_SERVER` makes no difference, so your `0` won't stop the prompts. They appear when server-side checks aren't reaching the session and the API has stopped accepting the fallback requests. In a terminal the message reads `Auto mode can't check actions in this session, so this one needs your approval`.